**Q: I trained totalVI on my CITE-seq data and `get_normalized_expression` gave me back two things. The first one is the protein, right?**

No, the order is the reverse. In the totalVI CITE-seq reference of the scvi-tools skill in Anthropic's Bio-Research plugin (repository anthropics/knowledge-work-plugins), calling `model.get_normalized_expression(return_mean=True)` on a trained totalVI model returns a pair with normalized RNA expression first and denoised protein expression second. CITE-seq measures RNA and surface proteins, and totalVI models both jointly, so there is one output for each. The reference keeps the RNA as a layer of the AnnData object and the protein in `obsm`:

```python
rna_norm, protein_denoised = model.get_normalized_expression(return_mean=True)
adata.layers["totalVI_normalized"] = rna_norm
adata.obsm["protein_denoised"] = protein_denoised
```